**I've seen people add `cache_control` markers wherever it feels right in a Claude API request. Any harm in that?**

Yes, improvised markers are a pitfall of prompt caching. Placement should come from a design with four parts:

- **Prefix-match invariant:** the cacheable part is a prefix that stays byte-stable across requests.
- **Stability classes:** sort inputs by how often they change.
- **Breakpoint patterns:** for agent loops, the robust shape is one explicit breakpoint (a marker) on the static prefix plus top-level automatic caching for the tail.
- **Anti-patterns:** dynamic content above a breakpoint, for example, breaks the cache.

Cache writes are billed above base input, so a marker that never earns a read adds cost. Anthropic's prompt caching guidance has the full placement workflow.